**Copying data when the user moved their Claude files folder**

Projects that already had a folder in the earlier location keep using it after a user changes their Claude files folder. An administrator moving Claude Desktop on third-party (3P) data by copy therefore takes two folders to the new device: the earlier one and the current one. The current path has to be read in the app on the old device, so it is noted before the app is quit. Before Claude Desktop 19.9903.0 it appears as **Cowork files** in **Settings > Cowork**; otherwise it is **Storage folder** in **Settings > Desktop app**.